A spend figure shown alone tends to prompt only the question of whether it can be lower. Claude Enterprise admins get a more useful discussion by agreeing on the amount first, using trends and team-level views. Next they tie it to work, with smart reports for workstreams and kinds of output and surveys for members' own accounts. Only then do they judge whether the spend suits their priorities, an answer that can differ by team. Assigning someone to revisit the numbers regularly helps while the work mix settles. This sequence is how admins make the case for spend.